Counting the follow-up turns and retries needed to reach a usable result shows which Claude model suits a type of work. Roughly equal counts mean either model will do, so the familiar one can stay. Fewer turns, or a finding that matters, earns a model that kind of job. A fair test defines a good result in advance, then uses identical prompts and files, fresh chats and the default effort setting. Anthropic suggests running it on Opus and Sonnet with one bounded task and one long, multi-step task.